Anthropic lets a platform's word stand in for its own check once the platform marks a customer as eligible for Enterprise Frontier Safeguards (EFS). As a result, onboarding that customer on Claude Platform involves no EFS verification link: none is created and none is sent. A link may still turn up in the Claude Console during the add or mark step for a user profile. For a marked customer it's unnecessary; it points to https://portal.anthropic.com, the Verification Portal.